**Editing pass: fixing the captions in a Claude Code adoption report**

An analyst drafted chart captions from Claude Code Analytics API data, pulled with Admin API credentials on the Claude API. An editor who knows the fields rewrote four of them.

**Draft:** "Commits and PRs by our engineers."
**Revised:** "Git commits and pull requests created through Claude Code."
The charted fields are `commits_by_claude_code` and `pull_requests_by_claude_code`. They count what went through Claude Code's own commit and PR functionality.

**Draft:** "Acceptance rate of all Claude Code tools."
**Revised:** "Share of Edit, MultiEdit, Write and NotebookEdit proposals that users accepted."
The `tool_actions` object covers those four tools under `edit_tool`, `multi_edit_tool`, `write_tool` and `notebook_edit_tool`. Each supplies two counts, as in `"write_tool": {"accepted": 8, "rejected": 1}`. The percentage is the analyst's calculation, here 8 of 9 or about 89%.

**Draft:** "Usage by code editor."
**Revised:** "Usage by terminal or environment."
`terminal_type` records where Claude Code was run. Example values are `vscode`, `iTerm.app` and `tmux`, so the category is wider than editors. Because these are examples, the chart should plot whatever values arrive.

**Draft:** "All company Claude Code usage, by plan."
**Revised:** "Usage authenticated against our Claude Console organization, by customer and subscription type."
Only that usage appears in the records. The series come from `customer_type`, which is `api` or `subscription`, and from `subscription_type`, which is `enterprise`, `team` or `null`. The editor also asked for a visible "none" group, since `null` means that no subscription type was reported with the usage. Usage from people signed in with a Claude subscription plan is attributed to their claude.ai organization and is absent from this API.